**Q: Did the startups Anthropic interviewed about Claude Tag have any experience in common?**

They did. "The Claude Tag guide for startups," published on November 13, 2026, reports that everyone the authors spoke with shared an "aha!" moment. Each described realizing that a minutes-long conversation with Claude Tag, which puts @Claude in a team's Slack channels, had replaced days of work or had uncovered insights that would otherwise have remained hidden. This held across eight startups whose setups differed: some had Claude in nearly every channel, and others concentrated on one or two use cases.